Three details must reach the provider company before its customer deploys an Enterprise Frontier Safeguards (EFS) S3 bucket: the AWS region, the bucket's name and the AWS account's ID. The customer then runs the CloudFormation deploy command with `UserProfileId=<user profile ID>` added at the end and lets the company know when it has finished. Registering the bucket and pressing "Test setup" belong to the company, not to the customer. This division of work applies whenever another company gave the customer the `OrganizationId`.